**Q: Where do I see which domains a locked-down Anthropic Cloud environment can reach? Using Terraform.**

Look under `config.cloud.networking.limited` in the `anthropic_beta_environment` data source of the Anthropic Terraform provider. This is the limited network policy type, and it has three read-only attributes. `allowed_hosts` is a List of String that specifies the domains the container can reach. The other two, `allow_mcp_servers` and `allow_package_managers`, are Booleans that permit some outbound access beyond that list, so check them alongside it.

```hcl
data "anthropic_beta_environment" "example" {
  environment_id = var.environment_id
}

output "allowed_hosts" {
  value = data.anthropic_beta_environment.example.config.cloud.networking.limited.allowed_hosts
}
```